**"is_virtual" in `ccr_agent_updated`**

"is_virtual" is a value that can appear in the `updated_fields` array of the Compliance API activity `ccr_agent_updated`, returned by `GET /v1/compliance/activities`. It shows that the update was the first administrator action on an auto-provisioned Claude Code agent, which is a durable state change even if no other field was supplied. The activity is emitted with "is_virtual" alone when such an agent is promoted to a configured one, either through an update request that targets it or through binding an agent proxy profile to it.

```json
{
  "type": "ccr_agent_updated",
  "agent_id": "cagt_01HX...",
  "updated_fields": ["is_virtual"]
}
```